Stored channel and workspace IDs aren't permanent keys in the Claude Tag API, a beta for Claude Enterprise organizations only. One can start returning `404` because the channel or workspace was removed, or because it got another ID. To recover, find the workspace in your list of workspaces, or look the channel up by Slack's own IDs. If the workspace list request fails too, hold on to the stored ID, since it might still be valid, and fix that failure first.